How can the developer of a restaurant menu translator tell whether Anthropic can actually reach the Azure key he just registered? He was planning to send a test request and guess from the result. Claude Platform has a check built into the Claude Console for customer-managed encryption keys (CMEK).

On the Data retention page, the **Encryption keys** list shows a **Verify** control next to the newly added Azure Key Vault key. He clicks it and reads the status. **Connected** means the check passed, and he can go on to attach the key to a workspace, a step that can't be undone. **Connection failed** means it did not pass, and the Troubleshoot CMEK guidance covers the fixes. One known cause is a key that lacks the tag `anthropic-org-<ORGANIZATION_UUID>=true`.